Kwame administers databases for an online retailer. He wants a list of only those outbound-traffic policies that concern database connections, and he has been guessing from host names that contain "db".

The Compliance API states the connection kind directly. Every new agent proxy rule, a rule that decides what happens to a session's matching outbound requests, is recorded as `ccr_agent_proxy_rule_created`, and its `protocol` field gives the kind of connection the rule applies to. The possible values are `"http"`, `"mysql"`, `"postgres"`, `"ssh"`, `"tcp"` and `"unspecified"`.

Kwame fetches the activities with this request:

```
GET /v1/compliance/activities?activity_types[]=ccr_agent_proxy_rule_created
```

In his own code he then keeps the entries whose `protocol` is `"mysql"` or `"postgres"`. His filter should also expect `"unspecified"` and set those entries aside for a manual look.